**Code review: a streaming function for the Claude API in Python**

The submitted code streams a reply with the Claude API Python SDK and builds the result by hand:

```python
parts = []
with client.messages.stream(
    model="claude-opus-5-6",
    max_tokens=64000,
    messages=[{"role": "user", "content": "Write a story"}]
) as stream:
    for text in stream.text_stream:
        print(text, end="")
        parts.append(text)
```

**The `parts` list duplicates the SDK's work.** The `client.messages.stream()` helper already assembles text, tool inputs and usage. Drop the list and call `stream.get_final_message()` after the loop, inside the `with` block. That also exposes output tokens as `final_message.usage.output_tokens`.

**The `print` call does not flush.** Add `flush=True` so that each token shows immediately.

**Errors are unhandled.** Put the entire `with` block in a `try`. Catch `anthropic.APIConnectionError` for a lost connection, then `anthropic.RateLimitError` for rate limiting, then `anthropic.APIStatusError` for other API errors, whose code is in `status_code`.

The revised version:

```python
try:
    with client.messages.stream(
        model="claude-opus-5-6",
        max_tokens=64000,
        messages=[{"role": "user", "content": "Write a story"}]
    ) as stream:
        for text in stream.text_stream:
            print(text, end="", flush=True)
        final_message = stream.get_final_message()
        print(f"\n\nTokens used: {final_message.usage.output_tokens}")
except anthropic.APIConnectionError:
    print("\nConnection lost. Please retry.")
except anthropic.RateLimitError:
    print("\nRate limited. Please wait and retry.")
except anthropic.APIStatusError as e:
    print(f"\nAPI error: {e.status_code}")
```

The two retry messages differ on purpose: a dropped connection calls for a retry, while a rate limit calls for waiting first.